**Q: Our identity provider sends roles as a list of objects, one per application. Can the Claude apps gateway read that, and can I add the setting while some replicas are still on an older build?**

The Claude apps gateway can read it through `oidc.groups_jsonpath`, which pulls groups from a list of objects in the token and is used in place of `groups_claim`. This example takes role names from the entry whose `resource_id` is `<id>`; substitute your provider's field names and ID:

```yaml
oidc:
  groups_jsonpath: $.user_authorization[?@.resource_id=='<id>'].permissions[*].name
```

Upgrade first, though. The key requires v2.1.331 or later on each gateway replica, and an older gateway fails to boot when the key is in `gateway.yaml`. To keep other applications' roles from counting as groups, filter on an ID your provider assigns instead of a display name.